A developer at a consulting firm writes an offboarding script that removes a finished client engagement's claude.ai project and then marks the ticket "everything erased." That label overstates what happened. The script calls Delete project, an endpoint of the Compliance API that is available only to Claude Enterprise organizations and needs a Compliance Access Key with the `delete:compliance_user_data` scope.

For a project in the new projects experience, the call deletes the project together with its remote sessions, its attachments, and the memory that Claude keeps for it. Several kinds of content can still survive: some remote sessions, sessions from before an upgrade from a classic project, scheduled tasks, published artifacts, files left on users' computers or self-hosted runners, files that users uploaded, and some chats. A 200 response means the project is gone, so the ticket should say "project deleted" and name those categories as possible leftovers.